**List, dry run, apply: the three ways to call the add-in cache script**

An administrator on macOS who wants to clear an Office add-in's manifest can work in three steps of rising consequence. Leaving off all arguments produces a listing. Naming an ID with `--id <GUID>` yields only a dry run. The operation becomes destructive when `--apply` is added after the ID:

```bash
./scripts/clear-addin-cache.sh --id <GUID> --apply
```

The script with these three modes is `clear-addin-cache.sh`, part of the claude-for-msft-365-install plugin in Anthropic's anthropics/financial-services repository.